**Reading `linked_organization_billing_unavailable`**

`linked_organization_billing_unavailable` (`402`) has two meanings in Claude Platform linked billing (beta). Before a reply starts, Anthropic can't bill the customer's organization, for example because of a suspension; no reason is given, so the customer should check their Claude account and billing status with Anthropic. After Claude has begun replying, exhausted credit is the usual cause, though a suspension is possible; the customer should buy credits or check their account. Without streaming, both arrive as HTTP `402`, so apply both fixes. Zero credit on arrival produces `linked_organization_spend_limit_reached` instead.